**Should a running MCP tunnel keep its setup token? (Claude Enterprise)**

*Our tunnel is up and working, but the setup token runs out tomorrow. Do I need to rush a new one in to avoid an outage?*

No. An install that's already running has no need for the setup token. Its purpose is to let the tunnel stack's setup component add, view, and revoke the tunnel's certificate authorities (CAs). The lifetime is short, either 1 day or 7 days, as selected by the Owner or Primary Owner who created it in claude.ai.

Now that setup is finished, an Owner should revoke the token. You'll need a new one later when you replace the CA that the setup component created. The expiries that break requests are those of the connect token, server certificate, and CA.